Grace freelances on websites and has stopped making commits, since `/rewind` in Claude Code has rescued her several times. A second developer now joins a client project and asks to see what changed last quarter.

Claude Code checkpoints, the restore points behind `/rewind`, can't fill that role. They are designed for quick, session-level recovery and don't replace version control. Claude Code keeps file snapshots for the 100 most recent checkpoints in a session and deletes them by default about 30 days after the session last saved one.

Grace should use both tools. `/rewind` handles a bad edit in the current session. Version control, such as Git, handles commits, branches, permanent long-term history and collaboration with her new colleague.